A tight `max_tokens` value, meaning a low limit on response length in the Claude API, was measured in Anthropic's coding runs. The cap cut off a large share of the attempts, and few of those were solved. Each capped attempt cost less, but the runs bought proportionally fewer solves. Cost per solved task therefore did not improve.